**Q: ICD-10 connector not enabled. What is the coding skill supposed to do?**

It is supposed to stop. The icd10-cm-skill, in the healthcare plugin of Anthropic's anthropics/healthcare repository, depends on the ICD-10 Codes connector for code lookup through tools such as `search_codes`, `lookup_code` and `validate_code`. If those tools are not available, the skill tells Claude to halt and tell the user that the ICD-10 Codes connector needs to be installed or enabled. Claude is also told not to produce codes from memory as a fallback. The skill explains that codes recalled without verification are exactly where stale-code-set errors come from, since ICD-10-CM code sets change every October.